A research engineer, Malik, works in a lab repository whose `.mcp.json` defines five MCP servers. He relies on two of them, `memory` and `github`, and wants those connected without a question, but he isn't ready to approve the other three.

Approving by name is the job of the Claude Code setting `enabledMcpjsonServers`. It takes an array of server names, written as they appear in `.mcp.json`, and Claude Code connects those servers without asking:

```json
{
  "enabledMcpjsonServers": ["memory", "github"]
}
```

The key is unset by default. It suits Malik better than `enableAllProjectMcpServers`, which would approve all five. If either name also appears in `disabledMcpjsonServers`, the rejection wins. He can put the key in any settings file, though in a folder whose trust dialog he hasn't accepted, Claude Code ignores it in the shared `.claude/settings.json` and honors it from user settings, managed settings and `--settings`.